**Scorable and unscorable criteria compared**

Anthropic's Small Business plugin has a hiring-screener skill whose rubric, the list of job requirements that candidates are scored on, follows one drafting rule: a criterion has to be checkable against a resume. The skill's stated reason is that vague criteria get scored on impressions. It contrasts two pairs.

| Rejected wording | Preferred wording |
|---|---|
| "Strong communicator." | "Has worked directly with commercial customers on site — scheduling, explaining work, handling complaints." |
| "Culture fit." | "Has worked in a small team without a dispatcher, self-directed on route." |

The two rejected phrases fail for different reasons. "Strong communicator" cannot be measured from a resume, and the skill says that in practice it turns into a proxy for writing polish, which is itself a proxy for schooling. The replacement gives the screener something to look for and quote. "Culture fit," in the skill's view, is not a criterion at all. It is the place where unexamined preference hides, and it will not survive being read aloud. The remedy is to take whatever the owner actually means by the phrase and state it as behavior.

The skill's examples of should-have criteria, the weighted items that determine ranking, are concrete in the same way: years doing comparable work, specific systems or equipment, scale handled, and supervisory experience where the role includes it.

A sample rubric in the skill, written for a commercial service tech at a made-up company called Okonkwo Mechanical, is notable for what it omits. It has no degree requirement, no "professional appearance" item, and no minimum-years figure that would exclude a strong two-year tech. The standard it illustrates is that everything listed should be something the owner would defend out loud to the person not hired.